Three values must be ready before a self-hosted Claude Managed Agents server uses PostgreSQL: a connection string, a server API key, and a key for encrypting stored credentials. The server has no built-in value for any of them. They go in `store.database_url`, `server.api_key`, and `store.credentials_encryption_key`, and `store.backend: postgres` is what makes them mandatory. Two have an exemption. With `auth.refuse_server_api_key` set to `true`, the API key can be omitted. With `store.allow_unencrypted_credentials` set to `true`, the encryption key can be omitted, although certain deployments still need it, such as one whose database has ever had a key.